**New to this. How much can Claude Sonnet 5.5 read and write at once, can I give it pictures, and how recent is its knowledge?**

Claude Sonnet 5.5 has a context window of 1M tokens, which is the room it has to work with in a request. A single response on the synchronous Messages API can run to a maximum of 128K tokens.

Pictures are fine as input: the model accepts text and images, and its output is text.

On recency, Anthropic gives two dates, and for Claude Sonnet 5.5 both are June 2026. One is the training data cutoff. The other is the reliable knowledge cutoff, the date through which the model's knowledge is most extensive and reliable.